# Glossary: five terms in Anthropic SDK tracing with OpenTelemetry

**Span.** The record of one operation within a trace. With OpenTelemetry, the Anthropic SDK can emit two kinds: a span per request that it sends, and a span per tool use that its tool runner executes. They are created inside your application.

**Tool runner.** The part of the Anthropic SDK that runs tool uses. Because each tool use that it runs can get a span, tool executions are traceable alongside the requests to Claude. An agent run made of two requests and one tool use handled by the runner can therefore be seen as separate steps.

**Exporter.** The OpenTelemetry component that delivers spans to a destination. It belongs to your application, not to the Anthropic SDK. The division of labor is that the SDK produces spans and your exporter ships them.

**Console exporter.** An exporter whose job is to print spans. It matters mainly to newcomers: an application that doesn't use the OpenTelemetry SDK yet installs that SDK with a console exporter during setup. When OpenTelemetry is already present in the application, that installation is unnecessary, and installing or upgrading the Anthropic SDK to its latest version is the only install work.

**Observability platform.** The system where you view traces. Spans from the Anthropic SDK show up there nested in your own traces, so a Claude request or a tool use can be read in the context of the application work around it.

Put in order, the terms describe one flow: the SDK or its tool runner performs an operation, the SDK emits a span for it, and the application's exporter sends that span to the console or to the observability platform.